`/design-handoff` is the command that invokes the `design-handoff` skill in Anthropic's design plugin (GitHub repository anthropics/knowledge-work-plugins). Its argument hint is `<Figma URL or design description>`, and the usage line reads:

```
/design-handoff $ARGUMENTS
```

The input decides how the work starts. Given a Figma URL, the skill tells Claude to pull the design from Figma. Without one, Claude is told to work from the description or screenshot that the user provided.